Will any certificate do? A developer at a marine equipment distributor has a template for internal web servers and plans to reuse it, unchanged, for the link between Claude and the order-tracking tools.

MCP tunnels in Claude Enterprise set rules at two levels. The organization's certificate authority (CA), which issues certificates, has to follow them, and so does the server certificate. Meeting the rules for one doesn't cover the other. Before issuing anything, the developer compares the CA and the template separately against the feature's Certificate requirements.

If a CA from an early attempt ends up unused, it can be revoked as a setup repair. Expiry needs attention too: on a research preview tunnel marked "This is a beta tunnel", the server certificate expires after 90 days, so renewal on Helm or Docker Compose has to run until the tunnel is replaced.